**My assistant answered from a cached copy of the Claude docs. Can I rely on it?**

*It uses the claude-api skill, said its fetch had failed, and warned that the data might be old. Where do I verify?*

Take the warning seriously. Cached copies, such as the language-specific files bundled with the claude-api skill, may be outdated. The current Claude Platform documentation is on platform.claude.com and in the Anthropic SDK repositories on GitHub, for example `https://github.com/anthropics/anthropic-sdk-python` or `https://github.com/anthropics/anthropic-sdk-typescript`. Cached content serves as a fallback when a fetch fails because of network issues or a changed URL. Note its cache date, then check the detail you depend on directly on platform.claude.com or in your SDK's repository.